**Our Claude for Government Config page talks about "Cowork", but my users' Claude Desktop app talks about "tasks". Are those two different features?**

They are the same feature under two names. The Claude for Government documentation and the **Config** page in the admin portal use the name Cowork, while Claude Desktop 19.28495.0 or later calls it tasks.

When a member on one of those versions asks about tasks, the setting to look at is **Cowork in Claude Desktop**. It is on by default and lets members give Claude longer work, such as research, analysis, and drafting documents, that Claude completes on its own in Claude Desktop.